Knowing whether a session is idle, has hit an error or has produced a reply depends on reading the events it emits. Claude Managed Agents (beta) labels both incoming and outgoing events with `{domain}.{action}` strings, so `session.status_idle` and `session.error` share one domain while `agent.message` has another. The received events that describe state and progress fall into three kinds, named session events, span events and agent events.